**Q: My reconnect code pops an approval dialog for anything marked `ask`, and users complain that they're approving the same custom tool action twice. Did the first approval get lost?**

The field alone doesn't mean that it was lost. In Claude Managed Agents (beta) with async tools, a custom tool call keeps `ask` as its `evaluated_permission` even after your client has allowed it. When you answer the leftover calls after a reconnect, skip the second confirmation for a custom tool call that you already allowed. Run it and return a custom tool result. Check your own record of started calls first, because a call that you already started shouldn't be started again.